**`compartment_uuid` and where access must be granted on AWS KMS**

`compartment_uuid` is a condition that can appear in the AWS KMS key policy of a customer-managed encryption key (CMEK). It must list the compartment ID of each workspace the key is attached to, and a missing workspace fails verification. The same policy is also where Anthropic's role has to receive its access. Granting that access through IAM instead of the key policy itself causes verification to fail too.